**I started a Claude Managed Agents session without any spending limit and it's getting expensive. Can I attach a budget to it now?**

You can't. A session budget, the hard cap on a session's cost at public list rates, is create-only. Trying to add one to a session that was created without it returns a 400. If you want a cap, supply `budget` in the request that creates the session. For a session that was created with a budget, updates accept exactly two changes to it. One is changing the cap to a different amount, which must be strictly greater than the list cost already consumed. The other is removing the budget entirely.